**A comment or trailing comma breaks a Claude Code settings file**

Leaving a comma after the last item, or adding a note that begins with `//`, makes a Claude Code settings file invalid, because the format is strict JSON. The problem surfaces at the next start under the name Settings Error. In an interactive session, its dialog lets you fix the file with Claude's help, exit, or continue without the broken settings. To check after a save that Claude Code picked up the file you edited, use the `/status` command in a session.